To listen to audio captured from a Zoom Video SDK for Linux session, or to turn it into an MP3, the tool is told how the raw data is laid out. The options `-f s16le -ar 32000 -ac 1` do that, matching the format given in the partner-built Zoom plugin's Linux guide: PCM 16-bit, 32kHz, mono. Conversion uses ffmpeg:

```bash
ffmpeg -f s16le -ar 32000 -ac 1 -i audio.pcm output.mp3
```

Playback uses ffplay:

```bash
ffplay -f s16le -ar 32000 -ac 1 output/audio/mixed_audio.pcm
```